`QtVideoWidget` is the video display class in the Linux Qt example of the Zoom plugin's SDK wrappers guide (anthropics/knowledge-work-plugins). It derives from `QWidget`, declares `Q_OBJECT`, and keeps the latest frame in a `QImage` protected by a `QMutex`. Its `updateFrame` method locks, stores the frame and requests a repaint.

```cpp
class QtVideoWidget : public QWidget {
    Q_OBJECT
    
public:
    explicit QtVideoWidget(QWidget* parent = nullptr);
    void updateFrame(const QImage& frame);
    
protected:
    void paintEvent(QPaintEvent* event) override;
    
private:
    QImage m_currentFrame;
    QMutex m_mutex;
};

void QtVideoWidget::updateFrame(const QImage& frame) {
    QMutexLocker lock(&m_mutex);
    m_currentFrame = frame;
    update();  // Trigger repaint
}
```